A food-truck finder sends each user question to Claude, and its developer wants Claude to consult a hosted permits-and-locations tool server. He assumed he would register the server once somewhere and forget it.

With the MCP connector in the Messages API (beta; MCP stands for Model Context Protocol), the server is described on each request, in two matching parts. The `mcp_servers` array holds connection details, meaning the URL and any authentication. An `mcp_toolset` entry in the `tools` array states which of that server's tools are enabled and how they are configured.

```python
response = client.beta.messages.create(
    model="claude-opus-5-6",
    max_tokens=1000,
    messages=[{"role": "user", "content": "Which trucks are downtown today?"}],
    mcp_servers=[
        {"type": "url", "url": "https://trucks.example.com/sse", "name": "trucks"}
    ],
    tools=[{"type": "mcp_toolset", "mcp_server_name": "trucks"}],
    betas=["mcp-client-2025-11-20"],
)
```

This Python SDK call, made on `client = anthropic.Anthropic()`, repeats both parts every time the app asks something.